Department heads at a staffing firm want model spending for the onboarding agents attributed to the right cost center. The app already tags each session with a cost-center code, but the service that signs proxy assertions never sees it.

A self-hosted Claude Managed Agents server can pass it along. With `inference.credentials.supplier: oauth_exchange`, the setting `inference.credentials.assertion.forward_metadata` (`CMA_INFERENCE__CREDENTIALS__ASSERTION__FORWARD_METADATA`) names the session metadata keys whose values go to the assertion callback, the HTTP service that returns the signed assertion. No keys are forwarded by default. After the developer adds the cost-center key, its value arrives as part of `session.metadata` in the request body.

The value is whatever the API caller wrote when tagging the session. A caller could enter another department's code, by mistake or on purpose. The callback should therefore check it against the firm's own records before signing anything that relies on it.